**Q: When is Anthropic's deal-screening skill meant to be used, and what wording sets it off?**

The deal-screening skill in the anthropics/financial-services repository, part of the private-equity plugin, names three situations: reviewing new deal flow, triaging inbound materials, and deciding whether to take a first call. Its description lists five trigger phrases: "screen this deal", "review this CIM", "should we look at this", "triage this teaser" and "deal screening". A CIM is a confidential information memorandum. An associate who has just received a broker's teaser could share it and ask "should we look at this", which matches one of those triggers word for word.